Tab is a shortcut to the highest-ranked follow-up prompt after a turn ends. That prompt is displayed dimly in the prompt box as ghost text, so a single press of Tab accepts it. If the list above the box begins with `1: run the tests you just wrote`, that is the text Tab takes. The behavior belongs to next-steps, the community plugin from anthropics/claude-plugins-community that suggests up to three next prompts.